# Comparison: what four POST settings endpoints in the Claude Organization API change

Several beta Organization endpoints in the Claude API write settings with `POST`, and they differ in scope and in how they treat anything a request omits.

| Endpoint | Path | What it does |
|---|---|---|
| Update Google-Managed Project Data Controls | `/v1/organizations/providers/google/projects/{project_number}/data_controls` | Turns a control on or off, or changes the key or bucket set for a region |
| Replace IP Allowlist | `/v1/organizations/ip_allowlist` | Replaces the whole allowlist with a new list |
| Set Workspace Rate Limits | `/v1/organizations/workspaces/{workspace_id}/rate_limits/{rate_limit_id}` | Sets or clears overrides for one rate-limit group in a workspace |
| Update Compliance Settings | `/v1/organizations/compliance_settings` | Updates the organization's Compliance Settings |

The first two treat omissions in opposite ways. When you update a Google Cloud project's data controls, any control or region you leave out stays as it is. When you replace the IP allowlist, any range missing from the request is removed, and the swap happens in one atomic write. Replacing the list also leaves enforcement alone: the call does not turn it on or off.

Reading before writing is possible for these settings. `GET /v1/organizations/ip_allowlist` (Get IP Allowlist) shows the current list and whether it is enforced. `GET /v1/organizations/compliance_settings` retrieves the Compliance Settings. For rate limits, `GET /v1/organizations/workspaces/{workspace_id}/rate_limits` (List Workspace Rate Limits) lists a workspace's limits, while the matching write addresses a single group through `{rate_limit_id}`.